After launching an agent on a hiking-trail guide's codebase, the developer wants to look at what is attached to that run and change one attachment. In Claude Managed Agents, attachments such as mounted GitHub repositories are session resources, and the Java SDK groups the operations for an existing session under `client.beta().sessions().resources()`, in the beta namespace.

```java
var listed = client.beta().sessions().resources().list(session.id());
var repoResourceId = listed.data().get(0).asGitHubRepository().id();

client.beta().sessions().resources().update(repoResourceId, ResourceUpdateParams.builder()
    .sessionId(session.id())
    .authorizationToken("ghp_your_new_github_token")
    .build());
```

`list(session.id())` returns the resources of that session. `update(resourceId, params)` changes one of them, and here it replaces the repository's authorization token. The two calls work as a pair, since the list supplies the resource ID that the update needs. Index `0` is right when the repository is the first resource listed.